**The Claude Code plugin cache and paths outside the plugin**

Claude Code's plugin cache holds a copy of each installed plugin, and Claude Code loads the plugin from that copy. A path that reaches outside the plugin's own directory, such as `../shared-utils`, therefore points at nothing once the plugin is installed. The same path works during development, when `--plugin-dir` loads the plugin straight from its source directory. Two fixes are available: move the shared files inside the plugin directory, or reference them through a symlink that sits inside it.